**I asked Claude to run my plugin's eval suite from inside a Claude Code session, and the output says `kept local`. I'm on a claude.ai subscription, so why no link?**

That's the default for this kind of run. When a Claude Code session starts `claude plugin eval`, such as when you ask Claude to run the suite, the HTML report isn't published, and the `Report:` line reads `kept local`. To publish it, have `--publish-report` added to the command:

```bash
claude plugin eval . --publish-report
```

The flag publishes the report even where it would stay local by default. Reports are published as private artifacts, which depends on a claude.ai subscription sign-in and on artifacts being available for your account.